**Do I pass `betas` as well as the middleware in Python?**

*I want at most three continuations per turn with Resumable Messages on claude-opus-5-6. What does the call look like?*

Neither `betas` nor `resumption` is needed, because the middleware makes the Python SDK enable this beta feature and send the header:

```python
from anthropic import Anthropic, BetaAutoResumeMiddleware

client = Anthropic(middleware=[BetaAutoResumeMiddleware(max_resumes=3)])

with client.beta.messages.stream(
    model="claude-opus-5-6",
    max_tokens=32768,
    messages=[{"role": "user", "content": "Write a 20,000-word guide to SQL indexes."}],
) as stream:
    response = stream.get_final_message()

print(response.stop_details)
```

`max_resumes=3` allows three resuming requests per turn. Check the final response before using it: it can be unfinished if the turn reaches that limit or gets no resumption token.